**When an MCP client has a token but needs more permissions**

At runtime, a Model Context Protocol (MCP) client may already hold an access token that does not cover the operation it requests. The recommended (SHOULD) server reply in the 2026-07-28 authorization specification for HTTP-based transports is `HTTP 403 Forbidden` (RFC 6750 Section 3.1) with a `Bearer`-scheme `WWW-Authenticate` header. That header gives the minimum needed scopes in the form `scope="required_scope1 required_scope2"` and points to the Protected Resource Metadata URI in `resource_metadata`, matching 401 responses. Readable text in `error_description` is optional. The failure type is named by `error="insufficient_scope"`.